Saypage is a plugin listed in the Claude marketplace at claude.com/marketplace/plugins/saypage, where an "Add to Claude" link lets a user add it to Claude. The plugin bundles two kinds of components. One is a Saypage connector, which connects to api.saypage.ai. The other is a set of skills for Instagram content and marketing work, each named for the task it handles, such as writing captions or planning a week of posts.